Three Standard seats and two Premium seats on a Claude Team plan produce $260 USD in monthly Claude API credits. Because that amount is over $200 USD, the linked Console organization is placed in at least the Build usage tier. Claude Ultra's $200 USD is not over that line, so it guarantees at least the Start tier, as does Claude Max's $100 USD. Beyond these minimums, claiming the credits leaves the tier alone, and the credits earn no progress toward a higher tier.